A real estate app downloads listing pages with its own HTTP code and pastes the text into prompts. The developer wants Claude to open the links itself, with a cap on the number of pages and on their size, but isn't sure where such options belong.

The web fetch tool lets Claude retrieve full content from webpages and PDF documents. In the Messages API, it is enabled by adding a `web_fetch` tool to the request's `tools`. Settings such as `max_uses`, domain lists, `citations` and `max_content_tokens` go on that tool definition. A Python SDK example with `claude-opus-5-6`:

```python
client = anthropic.Anthropic()

response = client.messages.create(
    model="claude-opus-5-6",
    max_tokens=4096,
    messages=[{"role": "user", "content": "Summarize https://example.com/article"}],
    tools=[
        {
            "type": "web_fetch_20250910",
            "name": "web_fetch",
            "max_uses": 5,
            "max_content_tokens": 25000,
            "citations": {"enabled": True},
        }
    ],
)
```

The URL sits in the user message, which makes it fetchable. The limits shown are illustrative and should be tuned to the app.